**Q: Experienced SRE here, skimming oncall-kit's card-declines example. Am I reading it right that a fix running overtime means you re-diagnose rather than keep waiting?**

You are. Under Escalation, the fictional card-declines triage reference in anthropics/oncall-kit gives each fix an expected window: about 15 minutes for failover and about 10 minutes for a rule rollback, both sample figures. If the window is blown, it concludes that "the classification is wrong" and says to re-run the first checks with the previously ruled-out branches back in. The same part also covers paging: a sustained decline-rate breach, as defined in ONCALL.md, sets page severity.